Request logs from a bike-shop parts finder show 1,000 turns last week, and in 60 of them the mechanic stepped away for about six minutes. The developer runs no background jobs and simply has to choose how long Claude Fable 5.1 keeps the parts catalogue stored between questions.

The prompt cache offers two durations for a repeated prompt opening. The 5-minute cache is cheaper to write but has to be rewritten after a longer gap, while the 1-hour cache costs more to write and outlasts such gaps. In Anthropic's August 2026 measurement on Claude Fable 5.1, a 20-issue triage job with 6-minute pauses, the two broke even at 3.1% of turns paused.

Sixty of 1,000 is 6%, above that line, so the 1-hour cache is the better candidate here. The 3.1% figure belongs to that job, that model, and its launch prices.